Order matters when a single turn from the Claude Messages API asks for more than one browser use or computer use member call: your application executes them in sequence. That group of calls is known as a batch action. On the way back, the results of those member calls echo the `toolset_name` field (`computer` or `browser`), which a result for a custom tool or any other non-member tool leaves out.